Every script at a catering company that asks Claude for menu descriptions begins by reading the API key and passing it along by hand. The developer wants less setup code, and he is also moving the scripts to a service account key scoped to the whole organization.

In the Anthropic TypeScript SDK, `apiKey: process.env["ANTHROPIC_API_KEY"]` is the default value, so it can be omitted. With the `ANTHROPIC_API_KEY` environment variable set, this line creates a client:

```typescript
const client = new Anthropic();
```

The new key adds one requirement. When an API key is a personal or service account key scoped to the organization, requests must carry the workspace ID in the `anthropic-workspace-id` request header. The TypeScript SDK has a per-request option for selecting the workspace, so the catering scripts set that along with the shorter client line.